**`client.beta.agents.create` runs once, in setup (Ruby)**

`client.beta.agents.create` creates a Claude Managed Agents agent and returns an object with its ID. Agents are persistent, so the call is made once and the ID is stored. Every later `client.beta.sessions.create` call receives that stored ID. In production, agent creation belongs in setup code and stays out of the request path.

```ruby
# Setup: run once, then store agent.id
agent = client.beta.agents.create(
  name: "Coding Assistant",
  model: :"claude-opus-5-6",
  system_: "You are a helpful coding assistant."
)
puts agent.id
```